**Who picks the tools, and where do they run?**

Suppose an application asks an agent to generate the first 20 Fibonacci numbers and save them to `fibonacci.txt`. The message describes the goal, and the choice of tools is left to Claude, which works it out from the user's text. A file write and a bash command chosen for this task both execute in the session's sandbox, built from the environment configuration. In Claude Managed Agents, a beta feature of Claude Platform, the process that makes these tool decisions is called the agent loop.